**From separate datasets to Leiden clusters**

Turning separate single-cell datasets into shared clusters requires preparation before training and analysis afterward. Beforehand, each dataset is tagged with its batch name, all are joined with `sc.concat`, counts are saved to `adata.layers["counts"]`, and only highly variable genes selected per `batch_key` with `flavor="seurat_v3"` are kept. Afterward, the trained model's latent representation is stored in `obsm` under `rep_key` and drives the neighbor graph, UMAP and Leiden clustering. In Anthropic's bio-research plugin, the scvi-tools skill packages this sequence as `integrate_datasets`.

```python
adata.obsm[rep_key] = model.get_latent_representation()
sc.pp.neighbors(adata, use_rep=rep_key)
sc.tl.umap(adata)
sc.tl.leiden(adata)
```